**The auto mode allow prompt in Claude Code**

Auto mode in Claude Code can block an action that Claude wants to take. Version 2.1.347 added a prompt for allowing such an action, and it appears when Claude stops without that action. If the blocked action is a command in the terminal, two key sequences answer the prompt: `ctrl+x y` always allows the command, and `ctrl+x o` allows it once.